A fan-fiction community site runs its chat, editing and search features in separate workspaces on Claude Models on Google Cloud (Anthropic managed). A developer wants one internal screen for reviewing flagged activity, and she expects to set up access workspace by workspace using `roles/claude.user`.

The fit is the Safety Cases API, and its access works at a wider level. The compliance permissions in Google Cloud IAM authorize that API for every workspace in the organization:

| Permission | Route |
| --- | --- |
| `complianceReviewCases.get` | `GET /v1/compliance/review/cases/{id}` |
| `complianceReviewCases.list` | `GET /v1/compliance/review/cases` |
| `complianceReviewCases.update` | `POST /v1/compliance/review/cases/{id}/respond` |
| `complianceReviewNotices.list` | `GET /v1/compliance/review/notices` |
| `complianceReviewItems.get` | `GET /v1/compliance/review/items/{id}` |

Among the three predefined roles, these five come only with `roles/claude.admin`. A caller holding just `roles/claude.user` or `roles/claude.viewer` gets HTTP 403, even on the read routes, so the screen's backend needs the Admin role.